The Preferred browser setting in Claude Cowork (Settings > Cowork, for Team and Enterprise organizations with both browsers enabled) extends to Cowork sessions on web and mobile. Such a session uses the built-in browser when that is the preference and the desktop app is open and online. It uses the extension when Claude in Chrome is the preference. To use Claude in Chrome, web and mobile sessions must be connected to a desktop, but the app doesn't have to be open.